**Can Cowork's computer use edit my `~/.vimrc` on a Mac?**

Not since Claude Desktop v2.26454.0 (2026-10-06). That release changed computer use in Cowork on macOS to no longer edit or save hidden files and folders in your home folder, such as `~/.vimrc` or `~/.aws`.

Two days later, v2.31226.0 (2026-10-08) refined computer use on macOS further. It stopped saving into hidden folders and stopped typing into an app that is not responding. Text was no longer reported as typed when nothing was. That release also stopped menu commands from being reported as disabled after an app was briefly busy, and it placed screenshots under the right step.